A marketing technologist wants to give Claude one more add-on in the campaign team's Slack channel while keeping the two it already has. He assumes he can send just the new one.

In Claude Tag's part of the beta Organization API, that would drop the other two. A Bundle, the package attached to Slack channels or workspaces, holds a list of Plugins, and Update Bundle Plugins replaces it. He first reads the current identifiers with Get Bundle Plugins, then posts all three in `plugin_ids`:

```
GET  /v1/organizations/claude_tag/bundles/{bundle_id}/plugins
POST /v1/organizations/claude_tag/bundles/{bundle_id}/plugins
```

The value of `plugin_ids` becomes the whole list. Null or an empty list clears it, and omitting the field changes nothing. The Plugin he adds must be available to the organization, whereas a Plugin the Bundle already holds can always be kept.